The `[verify]` flag in Anthropic's Claude for Legal plugins marks a citation that came from model knowledge alone. A citation that arrives through a research connector, such as CourtListener, is instead tagged with where it came from. When no research tool is connected at all, the reviewer note above the deliverable records that sources weren't verified, so the reviewing lawyer knows to check them.